**When to adopt `skills.store`**

`skills.store` lets self-hosted Claude Managed Agents keep skills in a bucket, but it shouldn't be part of your first steps on 0.20.0. After your servers run with it, 0.18.0 and earlier releases don't start on your database. Wait to use the setting until you're sure that you'll keep 0.20.0.